"Manually approve," shortened to Manual, is one of the three permission modes in Claude in Chrome. Its former name was "Ask before acting." With this mode selected, Claude pauses and asks for approval before each action, and the user reviews every request and chooses Allow or Deny. The exact flow depends on the side panel in use: the classic side panel presents a plan to approve first, while the Cowork side panel starts without one.